Discovery, Step 02 in Anthropic's forward deployed engineering (FDE) agent playbook, is where a team learns how the work is done today. The FDE team names five things that make it move fastest: well-defined standard operating procedures (SOPs), clearly articulated edge cases, one business DRI who settles conflicting information, subject matter experts (SMEs) with dedicated review time, and recordings of discovery sessions for Claude to analyze. These matter because, by the team's account, process knowledge in most enterprises is unwritten or often outdated and sits with people who are short on time.